# Tools for Agents in Claude Managed Agents on Amazon Bedrock

An agent in the beta Claude Managed Agents API for Amazon Bedrock has a tools array, and each element of that array is a tool configuration. The request type is `BetaManagedAgentsBedrockAgentToolParams`, a union, meaning that a value takes one of several shapes. There are four:

- the agent toolset, `BetaManagedAgentsAgentToolset20260401Params`
- an MCP (Model Context Protocol) toolset, `BetaManagedAgentsMCPToolsetParams`
- a custom tool, `BetaManagedAgentsCustomToolParams`
- the memory toolset, `BetaManagedAgentsMemoryToolset20261030Params`

When the API returns tool configurations, it uses the corresponding response union, `BetaManagedAgentsBedrockAgentTool`.

## Contents of the agent toolset

Amazon Bedrock does not support the `web_fetch` and `web_search` tools. For that reason `agent_toolset_20260401` holds six tools on Bedrock: `bash`, `read`, `write`, `edit`, `glob` and `grep`.

The restriction also applies to the `configs` entries of an `agent_toolset_20260401` tool. If any such entry names `web_fetch` or `web_search`, the request fails with a 400 error. Setting `enabled: false` on the entry does not avoid the failure, because naming either tool is enough to cause it.

## MCP servers through a gateway

The API also has types for an MCP server connection through a gateway. A request describes the connection with `BetaManagedAgentsAWSAgentCoreGatewayMCPServerParams`, the single member of `BetaManagedAgentsGatewayMCPServerParams`. API responses return the connection as `BetaManagedAgentsAWSAgentCoreGatewayMCPServer`, the single member of `BetaManagedAgentsGatewayMCPServer`.